**Q: When Claude Code reviews for security, I figured its job should just be flagging problems and leaving the fixes to us. Is that the recommended setup?**

No. Anthropic's guide "Scaling agentic coding across your organization" recommends using Claude Code to propose specific fixes as well as identify issues, and requiring specific, tested alternatives when it finds a problem. The guide gives two examples. For SQL, a response like "This SQL query is vulnerable to injection—here's the parameterized version" becomes part of its standard response pattern. For cookies, the warning "This cookie handling is insecure" should come with "Use httpOnly and secure flags with SameSite=Strict configuration." The guide calls these practices automated vulnerability remediation and secure alternative suggestions.